A 403 error from Claude Opus 5.6 on Claude Models on Google Cloud (Google managed) is what requests receive while data sharing is off. This status differs from the Claude API, where an unmet retention requirement yields a 400 error. A project that has approval to run the model with zero data retention (ZDR) isn't subject to the condition. Every other project on that Google managed platform needs to turn on data sharing.